**How Claude participates (Claude Tag setting)**

**How Claude participates** is the Claude Tag setting that controls when Claude replies to a Slack channel's messages. It exists only on channels, so workspaces and the organization as a whole don't have it. Admins aren't the only people who can adjust it: channel members can change it from Slack or from the channel's Configure page. Members lose that option when the scope's **Channel member edits** setting is **Block**.